Keisha, a wedding photographer, has already corrected how Claude words her client emails. Now she is adding a routine that drafts replies to inquiries, and she doesn't want to repeat that correction.

Anthropic's Small Business plugin handles this with a shared voice profile, the file `shared/voice-profile.md`. Its skill authoring reference requires that any built skill drafting something in the owner's name, whether an email, post, reply or letter, read that profile first in its draft step. From a skill's `SKILL.md`, the reference to the file is written as the two-levels-up path to `shared/voice-profile.md`. The new skill is also added to that file's reader table, so that a correction the owner makes once holds everywhere. For Keisha's reply skill, that means two edits: the draft step points to the profile, and the reader table gains an entry for the skill.